**Keeping a team within a range of releases**

An IT lead supports thirty developers, some on months-old Claude Code installs and others on releases his team has not tried yet. He has been tracking versions in a spreadsheet and sending reminders.

Claude for Government can enforce the range from the **Claude Code** category of the **Config** page. With **Minimum Claude Code version** set, Claude Code below that version does not start and tells the member to update. With **Maximum Claude Code version** set, Claude Code above that version does not start; this limit applies to the Claude Code command-line tool only. By default there is no minimum and no maximum. The settings reach the command-line tool after a member signs in, and while Claude Code is in early access the category appears only once the agency has access.